A nonprofit's operations lead, Kwame, is drafting next year's budget. His staff ask Claude questions in Slack every day, yet the Claude Tag usage page at `claude.ai/admin-settings/usage/claude-tag` reports $0.00 for their channels. He suspects the tracking is broken.

Nothing is broken. His organization's usage is being covered by a promotional credit, and the usage page doesn't count usage that a promotional credit covers, so it appears there as $0.00.

The figure Kwame wants is on the Claude Tag analytics page. He opens `claude.ai/analytics/claude-tag`, finds the **Spend by channel** table, and reads its **List price** column. That column gives each channel's list-price spend for the current month, and it includes the usage that the credit covered.